A reorganized naming scheme at a crossword-app studio leaves one Cloud Storage bucket out of line, the one receiving retained Claude prompts and responses for its newspaper clients. The studio is a platform using Enterprise Frontier Safeguards (EFS), in beta (Preview on Google Cloud), on Claude Models on Google Cloud (Google managed).

Replacing that bucket follows a fixed order:

1. Respond to the old bucket's open Safety Cases, the reports of possible misuse from automated review, and wait until they close.
2. In `main.tf`, add a second module block and output under new names, then run the Terraform commands again.
3. Set up notifications for the new bucket.
4. Sign in as an admin and save the new bucket.

The old bucket stays. Anthropic still needs it for data already stored, so the studio keeps it working until it expires.